A cloud environment in Claude Managed Agents (beta) gives every session its own fresh, isolated Linux container on Anthropic-managed infrastructure. Common languages, databases, and utilities are already installed in that container. Your choices are the environment's network rules and any extra packages to install. Anthropic runs the container, so you have nothing to host or operate.